**How to archive a federation issuer on the Claude platform**

To archive a federation issuer, a caller takes that issuer's path, appends `/archive` and sends a **POST** request. The full address is `/v1/organizations/federation_issuers/{federation_issuer_id}/archive`. The suffix is what separates this call from an update, which is also a **POST** but stops at `{federation_issuer_id}`. An `org:admin`-scoped OAuth access token is needed, and an Admin API key will not be accepted. In the Claude platform's beta organization API, this operation is named Archive Federation Issuer.